**New to Python here. My agent script can't import from `claude_agent_sdk`, and I'm honestly not sure where to begin. Any ideas?**

Three steps cover this in the troubleshooting advice of Anthropic's Agent SDK Development Plugin (agent-sdk-dev), a Claude Code plugin for building Claude Agent SDK applications. Its README says to make sure you have installed the project's dependencies:

```bash
pip install -r requirements.txt
```

If you use a virtual environment, activate it; that step applies only when your project has one. Then confirm that the Claude Agent SDK is actually installed:

```bash
pip show claude-agent-sdk
```

Those are the README's recommended fixes when importing from `claude_agent_sdk` fails: install the dependencies listed in `requirements.txt`, activate any virtual environment in use, and check for the SDK package with pip.